A production coordinator has just finished confirming where every machine sits on the plant map when the save fails. Will she have to repeat the work tomorrow in a new conversation? Possibly, and Claude is told to be open about it. If the plant setup page cannot be saved during floor-view setup, the daily-production-report skill in Claude for Manufacturing keeps the layout in the current task's `profile_path`, the location of the plant profile, and tells Claude to say that it lasts only for that task. The floor view, a schematic of the plant with each machine's numbers on it, finds its layout on every run in the profile's `### Floor layout - <site>` section, after `plant_setup.py find` has brought in the plant setup page. One outcome the floor view aims to prevent is a layout existing only in the task where it was set up, so that every new thread starts from nothing.